Dev handles small-business disputes by himself. He tracks cases in one tool, but half his files sit in a cloud folder and the rest on his laptop. When he sets up Anthropic's claude-for-legal litigation-legal plugin, he is unsure whether naming his case tool covers everything.

It does not, because the `/cold-start-interview` skill, the setup interview that writes his practice profile, asks solo lawyers two separate questions. The first is which case management software they use: Clio, MyCase, PracticePanther, Smokeball, Rocket Matter, paper files, spreadsheets or other. The second is document storage, phrased as "Where do matter documents actually live?", with Google Drive, Dropbox, OneDrive, the local filesystem or the case-management tool's own storage as examples. Dev names his case tool for the first question and describes both the cloud folder and the laptop for the second.